Tomás, an operations analyst at a bike-share company, keeps a hand-edited spreadsheet of when each MCP tunnel was set up and when it was retired, so that he can report how long tunnels live.

Both dates are already in the `BetaOrganizationTunnel` object, which the Claude Admin API's beta Archive Tunnel endpoint (`POST /v1/organizations/tunnels/{tunnel_id}/archive`) returns. `created_at` says when the tunnel was created. `archived_at` says when it was archived, and is `null` for a tunnel that is not archived. Each timestamp is an RFC 3339 datetime string:

```json
{
  "archived_at": "2024-11-01T23:59:27.427722Z",
  "created_at": "2024-10-30T23:58:27.427722Z"
}
```

Tomás can store the pair whenever a tunnel is deliberately retired. The call should never serve just to look up dates, since archival is irreversible. The endpoint is deprecated and superseded by `/v1/tunnels` on the Claude API.